An Android engineer at a bike-rental company is adding customer chat to the rider app with the Zoom Contact Center SDK. She has found all the calls she needs but is unsure which comes first.

The Zoom plugin's Contact Center runbook, in Anthropic's knowledge-work-plugins repository, gives a common order for native and mobile apps:

1. Initialize the SDK context early.
2. Get the service instance.
3. Initialize the service with `ZoomCCItem`.
4. Register the listener or delegate.
5. Call `login()` where it is required, typically for chat and ZVA.
6. Call `fetchUI()` to present the channel view.

Her feature is chat, one of the channels that typically needs `login()`, so she includes step 5 before `fetchUI()`. The listener is registered ahead of both calls. The runbook notes elsewhere that listeners attached too late are a cause of events not firing.